**My agent has some MCP servers configured, and its cloud environment uses limited networking in Terraform. Do I have to list every one of those endpoints as an allowed host?**

There is a dedicated switch. In the `anthropic_beta_environment` resource of the Anthropic Terraform provider, the boolean `config.cloud.networking.limited.allow_mcp_servers` permits outbound access to the MCP server endpoints configured on the agent, beyond those listed in `allowed_hosts` (the list of domains the container can reach). It defaults to `false`, so you need to turn it on:

```terraform
networking = {
  limited = {
    allow_mcp_servers = true
    allowed_hosts     = ["api.example.com"]
  }
}
```

Removing `allow_mcp_servers` from the configuration later keeps the current value. To withdraw the access, set it to `false` instead of deleting the line.